**Q: Inherited some C# that chains `TryPickContentBlockDelta` and `TryPickText` while streaming from Claude. Isn't one of those redundant?**

They filter at different levels, so keep both. When you stream from the C# SDK's tool runner (beta) with `runner.Streaming()`, the first call, `streamEvent.TryPickContentBlockDelta(out var deltaEvent)`, selects events that are content block deltas, meaning incremental pieces of the response content. The second call, `deltaEvent.Delta.TryPickText(out var textDelta)`, then selects the deltas that are text. The characters to display are in `textDelta.Text`.

```csharp
await foreach (var stream in runner.Streaming())
{
    await foreach (var streamEvent in stream)
    {
        if (
            streamEvent.TryPickContentBlockDelta(out var deltaEvent)
            && deltaEvent.Delta.TryPickText(out var textDelta)
        )
        {
            Console.Write(textDelta.Text);
        }
    }
    Console.WriteLine();
}
```

The second call also depends on the first, since it operates on the `Delta` of the `deltaEvent` that the first one produced.